**Which Claude project fits your work?**

A project in Claude keeps a knowledge base of uploaded files and a set of instructions that apply to every conversation inside it. Match your recurring task to one of these setups.

**You are preparing a product launch.** Create something like a Q4 product launch project and upload product specs, competitive analysis and messaging brainstorming notes. Any question or document draft in the project then starts with that context in hand.

**You pull findings from many sources.** A research support project is the fit. Centralize your competitive review, user research data and customer feedback, and ask Claude to help synthesize them, draft reports and keep recommendations consistent.

**You serve one client repeatedly.** Build a client account hub with the client's brand guidelines, past deliverables and communication history. Add instructions so that Claude matches the client's tone and refers to their specific context in proposals and reports.

**You are running an event.** An event planning workspace holds venue contracts, speaker bios and attendee data. Claude can help with run-of-show documents, attendee communications and post-event reports that stay true to the event's theme.

**You are hiring.** A job description generator gathers past job descriptions, team charters and internal headcount request documents, so the drafts you write with Claude reflect what the team really does and its culture.